Confirm the finding, propose the smallest change, wait for approval: these are the three requests in the fix prompt that self-hosted Claude Managed Agents can prepare after risk detection reports a risky act in a session. You can send the prompt to Claude Desktop or to Claude Code in the terminal. It isn't offered for every fix, since pausing an agent and changing a memory come without one. Where a prompt exists, send it with **Open in** under **Fix with Claude Code**.